**Q: New to this. My Python code for Claude Platform on AWS needs to print the request IDs, but how do I get at the HTTP headers?**

Call the Messages API through `with_raw_response`, which returns a response object exposing the headers. With the Python SDK's `AnthropicAWS` client (in beta) and the model `claude-opus-5-6`:

```python
from anthropic import AnthropicAWS

client = AnthropicAWS()

response = client.messages.with_raw_response.create(
    model="claude-opus-5-6",
    max_tokens=1024,
    messages=[{"role": "user", "content": "Hello!"}],
)

print(response.headers.get("x-amzn-requestid"))  # AWS request ID
print(response.headers.get("request-id"))  # Anthropic request ID

message = response.parse()
print(message.content)
```

The first header holds the AWS request ID, indexed in CloudTrail and useful with AWS support. The second is Anthropic's ID, meant for Anthropic support. Because `response` is the raw response, you call `response.parse()` to get the message and then read its `content`.